`web_fetch` in Claude Managed Agents is tested against two lists when the organization has domain restrictions set: the organization's list and the tool's own `allowed_domains` or `blocked_domains`. The test covers the requested URL and any URL that a redirect leads to, and exclusion by either list yields an error result. `web_search` follows the same two-list rule, returning only results that the organization's list and the tool's list both allow.